Tomasz, a backend developer, wants to show Claude a few sample leases and their summaries, and his first draft pastes them one after another with nothing marking where a lease ends and its summary begins.

The August 2024 Claude Cookbook guide "Summarization with Claude" marks each example with numbered XML tags, introduced by one line. In its Python prompt, sent to `claude-sonnet-5-5` through the Messages API, `document1` to `document3` hold the original texts and `sample1` to `sample3` hold their summaries:

```python
prompt = f"""Summarize the following text in bullet points. Focus on the main ideas and key details:
{text}
Do not preamble. Wrap your entire summary in <summary></summary> tags.
Use these examples for guidance in summarizing:
<example1>
<original1>
{document1}
</original1>
<summary1>
{sample1}
</summary1>
</example1>
<example2>
<original2>
{document2}
</original2>
<summary2>
{sample2}
</summary2>
</example2>
<example3>
<original3>
{document3}
</original3>
<summary3>
{sample3}
</summary3>
</example3>
"""
```

Tomasz copies this layout: each numbered example tag encloses a matching original tag and summary tag.